**Q: I see an `auto_raise` field on the spend limit when approving increase requests through the Claude API. What's inside it when it isn't null?**

In a response from the beta Approve Spend Limit Increase Request endpoint, a non-null `auto_raise` can look like this:

```json
"auto_raise": {
  "expires_at": "2019-12-27T18:11:19.117Z",
  "reverts_to": {
    "amount": "50000",
    "type": "amount"
  },
  "spend_limit_increase_request_id": "spend_limit_increase_request_id"
}
```

Its fields here are `expires_at`, `reverts_to` and `spend_limit_increase_request_id`. The object is read-only, and only a Claude Enterprise member's per-user limit can have one. The raise is set when that member's request is approved automatically, and Anthropic reverts the limit some time after `expires_at`. Setting the limit to a different amount before the revert ends the raise for good.